**Q: I was going to set the Visual Studio Runtime Library option to /MD for every configuration of my Zoom Video SDK app. One value for Debug and Release is what's recommended, isn't it?**

No, the recommended value differs by configuration. The Build Errors Guide in the Zoom plugin, which lives in Anthropic's knowledge-work-plugins repository, gives two settings for a Zoom Video SDK for Windows project. Debug builds use Multi-threaded Debug DLL (/MDd), and Release builds use Multi-threaded DLL (/MD). Your choice of /MD therefore matches the guide for Release only, and the Debug configuration should be switched to /MDd. The option is found under C/C++ → Code Generation → Runtime Library.